An operations manager who schedules software fixes for a retail chain worries that better scanning will produce problems faster than her staff can close them. KPMG's Todd Lohr addressed this gap in an interview that Anthropic published on November 23, 2026. Lohr, KPMG US Vice Chair and Head of Client Technology & Innovation, predicted an "acceleration effect" over the next several months.

His reasoning linked finding to fixing: "As AI enables organizations to identify vulnerabilities and risks faster, AI will also become increasingly important to responding at that same speed." In Lohr's forecast, faster discovery raises the importance of AI on the response side too. This was a prediction, offered just after he described KPMG using Claude Mythos to look at vulnerabilities across the enterprise and then using AI to quickly patch and secure the enterprise against them.